**Q: Prompt injection only affects the session where it happens, doesn't it? Once that session ends, the damage should be gone.**

That stops being true when a writable memory store is attached. Claude Managed Agents (beta) attaches memory stores, which persist across sessions, with `read_write` access by default. Suppose the agent handles untrusted input, such as user-supplied prompts, fetched web content, or third-party tool output. A successful injection could write malicious content into the store, and later sessions would read that content as trusted memory.

Limit the exposure by setting `"access": "read_only"` on the `memory_store` resource for reference material, shared lookups, and any store the agent has no need to modify. A `read_only` mount rejects writes at the filesystem level.